**One client insists on terms that differ from our house playbook. Am I right that privacy-legal lets me record that for just their matter?**

You are. The `matter.md` template in the matter-workspace skill of the privacy-legal plugin (Anthropic's claude-for-legal repository) has a "Matter-specific overrides" section for any deviation from the practice-level playbook that applies to that matter and only that matter. The template's examples concern a liability cap, tone and governing law: "LoL cap: client requires 24 months, not house standard 12.", "Tone: relationship-preserving — counterparty is a strategic partner." and "Governing law: must be English law, not Delaware."

The "Key facts" section just above it takes 2–5 sentences on what the matter is about, who the stakeholders are, what's at stake and what makes it different from the default playbook.